A school-bus routing company plans four project areas on Claude Platform, each with five live connections from agents to tool servers. The architect counted only three such connections on her Console screen and concluded there was plenty of room.

The connections are MCP tunnels, and her screen shows a partial picture. Tunnels are created in a workspace, one of the organization's separate project areas. The Console's **MCP tunnels** list displays tunnels in the current workspace only, and so does the MCP server picker for Claude Managed Agents.

The cap works differently: 10 active tunnels is the limit for the whole organization, not for each workspace. Her plan of 20 active tunnels exceeds it, and adding workspaces doesn't raise it. To learn how many are in use, she needs to count tunnels across all workspaces, then fit the design within 10.